The Stream returned by `client.getMediaStream()` handles both audio and screen sharing in the Zoom Video SDK for Web. Its audio methods include `startAudio()`, `muteAudio()` and `unmuteAudio()`. For sharing, `startShareScreen(canvas)` begins a share, `stopShareScreen()` ends it, and `startShareView(canvas, userId)` views another user's share. These navigation paths appear in the Zoom plugin's singleton hierarchy guide:

```javascript
client.getMediaStream().startAudio()
client.getMediaStream().muteAudio()
client.getMediaStream().unmuteAudio()
client.getMediaStream().startShareScreen(canvas)
client.getMediaStream().stopShareScreen()
client.getMediaStream().startShareView(canvas, userId)
```